**Cache misses on history in a browsing agent**

If an agent on the Claude API drives a browser and its cached conversation history stops being reused, compare the two requests for images. Moving from a screenshot-free history to one with screenshots, or stripping every screenshot out, is a change that hits the messages level of the prompt cache. Two tools come with this consideration, on identical terms: the computer use tool and the browser use tool.